The `claude-code/mods/` folder of the anthropics/claude-code-playground GitHub repository holds three Claude Code mods: `blast-radius`, `replay-theater` and `token-weather`. A mod is a plugin with a hooks module that can change what Claude Code does and draw its own UI. In common with the other Claude Code setups published in that repository, the three mods are personal setups shared as-is and are not recommendations.